For a five-minute stage demo, a hackathon team wants its hiking-trail advisor to visibly condense a chat. Afterward the same code will serve real hikers. Which token count should set off the summary in each setting?

The team is using keep-tail compaction, a Claude Platform beta (header `compact-2026-09-04`) that summarizes older turns and keeps the latest ones word for word. The trigger is a constant in the application's own loop. The Python example uses:

```python
COMPACT_AT_TOKENS = 2000
```

That figure is low on purpose, so that a short conversation crosses it and compacts. It works for the stage, where only a handful of questions get asked. It is not a production recommendation. Before launch, the team should raise `COMPACT_AT_TOKENS` to a value near the advisor's real input budget, so that compaction runs when the conversation is actually approaching that budget.